**How do I find out when the combined Chat and Cowork experience was switched on or off for our organization?**

The compliance activity feed, `GET /v1/compliance/activities`, uses a separate activity type for each direction. `org_chat_cowork_unified_enabled` records that the organization's setting for the unified Chat and Cowork experience was turned on, and `org_chat_cowork_unified_disabled` records that it was turned off.

Each record can include two booleans: `previous_value`, the setting's value immediately before the change, and `current_value`, its value immediately after. Both are optional and may be null. Request the two types together to see the setting's history:

```
GET /v1/compliance/activities?activity_types[]=org_chat_cowork_unified_enabled&activity_types[]=org_chat_cowork_unified_disabled
```